# Worked example: rolling out Claude Design on an Enterprise plan

An admin at a furniture retailer on the Enterprise plan wants to introduce Claude Design, the tool for creating designs, prototypes, and microsites through conversation with Claude. Enterprise plans allow access to be phased with custom roles, using the Design capability listed under Artifacts, so she grants that capability group by group and follows the four recommended phases.

**Phase 1: design system setup.** The recommendation is 2–4 trusted designers and design leads, and she picks three: two from brand design and one from product design. Mixing the disciplines lets the design system cover both brand identity and product UI patterns. The three create and validate the system, including product templates that everyone can use as a starting point. Before anyone else joins, they review generated output for brand consistency.

**Phase 2: design team.** The whole design team gets access, builds familiarity with the tool, and stress-tests the design system on real projects. Their feedback on design quality leads to refinements.

**Phase 3: product and UX.** Product managers, UX researchers, and adjacent functions come in, so that prototyping gets faster and design collaboration extends past the design team.

**Phase 4: broader organization.** She can open Claude Design to the entire company or to specific departments. In this phase and the previous one, she observes usage and gathers usability feedback.

Alongside the phases, she applies the recommended practices. Each phase gets a clear announcement so people know when their turn is coming. The early groups get a short training session and office hours. A feedback channel collects design system improvements, and creative uses of Claude Design are shared internally as examples.